# How to shrink a computer use or browser use toolset and confirm the saving

A toolset is a single declaration that brings in several member tools. On the Claude API, `computer_toolset_20260801` and `browser_toolset_20260801` each add input tokens to a request that declares them, and the member selection changes how many.

**1. Find the starting point for your model.** With default members, the approximate overhead is:

| Toolset | Claude Sonnet 5 | Other supported models |
| --- | --- | --- |
| `computer_toolset_20260801` | 4,590 | 4,520 |
| `browser_toolset_20260801` | 6,670 | 6,610 |

In round numbers, that is 4,500 tokens for computer use and 6,600 for browser use. Each total contains both the member tool definitions and the tool use system prompt (the special prompt that the API includes when tools are present), so don't add that prompt a second time. Both tools follow standard tool use pricing.

**2. Disable members that the task doesn't need.** The `configs` setting turns members off, which lowers the count in either toolset. Disabling `zoom` in the computer toolset removes about 410 tokens, which takes Claude Sonnet 5 from about 4,590 to about 4,180.

**3. Account for optional members.** Changes can run the other way too. The browser toolset has four optional members, and enabling all of them adds about 880 tokens.

**4. Estimate before sending.** Every number above is approximate. Use the token counting endpoint to estimate the original request and the trimmed one, then compare.

**5. Confirm afterwards.** The `usage` object in the response gives the exact count for the request that was sent.